**How do I pull the actual bytes of a file someone attached in a Claude chat? I'm working with the Compliance API.**

Call the Compliance API's "Download file content" endpoint:

```
GET /v1/compliance/apps/chats/files/{claude_file_id}/content
```

It returns the binary content of a file that is referenced in chat messages. You put the file's tagged ID, such as `claude_file_abc123`, in place of `{claude_file_id}`. Images carry a caveat: one created on or after December 15, 2026 (UTC) comes back as the original file, while an older image, or one whose original is unavailable, usually arrives as a JPEG copy that may be resized.